**Aren't message threads basically prompt caching under a new name?**

They are two independent things. A message thread (beta on the Claude Messages API) lets later turns send only the new messages, and it does that whether or not caching is on. Prompt caching has to be requested, either with your own cache breakpoints or with the optional top-level `cache_control`, which asks for caching on each turn. With the Python SDK helper:

```python
thread = client.beta.messages.thread(
    model="claude-opus-5-6",
    max_tokens=1024,
    cache_control={"type": "ephemeral"},
    system="You review pull requests.",
)
```

With neither in place, nothing is cached. Even when requested, caching begins only once the full conversation, together with `system` and `tools`, reaches the minimum cacheable length.